**What actually changes when we accept the Enterprise Frontier Safeguards terms?**

*I assumed accepting does nothing until I enable the feature on a workspace. We use Claude Models on Google Cloud (Anthropic managed) and have a few organizations.*

Acceptance has effects of its own, beyond the workspaces you intend to use. When you accept the terms for Enterprise Frontier Safeguards (EFS, in beta), the Compliance API switches on and begins recording activity. That happens for your organization and for every other eligible organization linked to your Verification Portal profile (https://portal.anthropic.com). An organization that you link to the profile later, after accepting, can end up with the Compliance API as well.

There's a second change: once the terms are accepted, an Organization Admin is able to turn off Anthropic Human Review.